**A user cuts in 45 seconds into a hold**

Your application left Claude's `wait` call unanswered on the Messages API because a job was running. The user then wrote something, and the job still isn't done. Stop holding and answer the call, extending the usual wording with a space and an instruction about replying:

```json
{
  "type": "tool_result",
  "tool_use_id": "toolu_02",
  "content": "No news. The wait ended after 45 seconds. If a message from the user follows that you have not answered and it needs a tool call, make that call now. Otherwise write your reply in a response with no call, even if you can only say that the work is still running. Do not call wait in that response."
}
```

The added sentences are Anthropic's recommended async tools text for a wait answer when a call stays running.